Before shipping a booking assistant for a chain of climbing gyms, Priya Venkataraman writes integration tests against the Claude API. One test deliberately misspells the string that enables an experimental feature, and she needs to know what outcome to assert.

Experimental features are requested by name in the `anthropic-beta` header. When that header contains an invalid beta name, the Claude API returns a `400` error response whose error type is `invalid_request_error`. Her test can send this:

```http
anthropic-beta: invalid-beta-name
```

It then checks for HTTP status `400` and for `invalid_request_error` in the `type` field of the `error` object. One limit applies to what the test proves: a beta that the organization has no access to produces the same `400` response, so the status and type alone do not show that the name was misspelled.